Amazon Bedrock was added, in an update dated June 30, 2025, to the list of platforms offering Anthropic's feature for grounding Claude's answers in cited source documents. The announcement dated a week earlier, June 23, 2025, had described general availability on Google Cloud's Vertex AI and on the Anthropic API. The feature offered on all three platforms is named Citations.